The breakdown-diagnosis skill in Claude for Manufacturing treats a complete lack of sensor data as ordinary. Its reference says this is very common, because most assets in most plants are not instrumented. Claude is told to proceed on the other four kinds of evidence (close-out notes, maintenance history, photos and the manufacturer's manual) and to say plainly that sensor evidence was unavailable. The reference puts it this way: "This is not a degraded run; it is the normal one."